Mixing up an OAuth client with the Video SDK key/secret is a credential mistake that can affect Zoom Video SDK work done through Rivet. The scenario where it is flagged authenticates with Video SDK JWT and relies on a single module, `VideoSdkClient`. That scenario is titled "Video SDK API Operations and Recording Workflow" and belongs to the rivet-sdk skill of the Zoom plugin in the anthropics/knowledge-work-plugins repository.